**Return values of dynamic workflow agents**

An agent's return value is how its findings reach the orchestration script in a Claude Code dynamic workflow (v2.1.154 or later). Each agent hands back what it found, and the script stores that in its variables for later stages, instead of the agent saving a report file. In Claude Cookbook runs, an agent that attempted a report-style file such as `SUMMARY.md` was told to return the content instead. Real work products, including converted documents, code and data files, still write to disk normally.